Does giving an upload a short lifetime ensure that it gets deleted from Claude Platform? That should not be assumed. A time limit makes the file expire, and Messages API requests that reference it fail from then on, but guaranteed deletion is not what the setting provides. Anyone planning data handling around it should first read the File expiration guidance for the Claude Files API. The setting is the upload parameter `expires_in_seconds`.